"The team behind the first AI software engineer" is how Anthropic's Problem Solvers page characterizes one of the six companies it features. The company is run by a former world champion of competitive programming, who held that title at age 17. It is Cognition, and its co-founder and CEO is Scott Wu.